**Comparison: large-company and startup NDAs in the nda-review skill**

The nda-review skill, part of the commercial-legal plugin in Anthropic's claude-for-legal repository, triages non-disclosure agreements (NDAs) as GREEN (should need only a signature), YELLOW (needs a lawyer on one or two points) or RED (stop). Its guidance differs with the counterparty. "Paper" below means the NDA form that a party supplies.

| | Fortune 500 counterparty | Startup counterparty |
|---|---|---|
| What the skill expects | Generally won't negotiate NDAs | Will usually take the company's own paper |
| Suggested approach | Calibrate whether a RED flag is truly a deal-breaker or merely "different from our form" | When their NDA has issues, the fastest path is often "let's use ours" rather than redlining theirs |
| What remains for a person | If the business relationship matters, whether to accept their paper; Claude is told to escalate that decision, not make it | Fetching the company's form |

Neither column involves bargaining. The skill says of itself, "It does not negotiate. It sorts." It also does not draft an NDA, so when the answer is "use our paper," the user pulls the company's form from the team's CLM (contract lifecycle management system) or document system.

The bucket also determines what happens in the CLM, provided that one is connected. For a GREEN NDA, the skill tells Claude to offer to create the CLM record in the standard NDA workflow. For YELLOW, the offer is to create the record with a note attached that lists the flagged items. For RED, Claude is told not to create a record at all, since the lawyer decides what happens next.